Every Friday, a developer at a surf-forecast service takes screenshots of the team's Claude settings pages and compares them with last week's, hoping to catch edits that the Google Cloud logs didn't show.

The logs have a defined scope. For Claude Models on Google Cloud (Anthropic managed), the Claude API run by Anthropic and reached through a Google Cloud project, Cloud Audit Logs entries appear under the `claude.googleapis.com` service. They cover only requests that pass through that service. A teammate opening the Claude Console shows up, but what follows can be missed.

The replacement for the screenshots is the Compliance API. To record changes made in the Claude Console, the developer turns on the Compliance API and reads its Activity Feed. Cloud Audit Logs remains the place to look for API activity that goes through `claude.googleapis.com`.